**Prompt injection and the three safeguards behind Claude in Chrome**

An AI agent that works in a browser is vulnerable to *prompt injection*. In this attack, malicious actors hide instructions in content such as a web page, an email, a document or a form field. The user may never see the instructions, yet they can redirect the agent to do something the user never requested. Anthropic illustrates this with email: if Claude has been asked to draft replies, a hidden instruction in one message could tell it to forward the user's other emails to the attacker.

In August 2026, Anthropic described three safeguards for Claude in Chrome.

*Training.* Anthropic trains Claude against a growing library of attacks drawn from its internal automated attackers, external red-teamers and real-world monitoring. Any new attack that succeeds against a current model joins the library, where it informs the training of future models and of deployed safeguards.

*Probes.* To read a page or open an email, the model makes a tool call, and the content comes back as a tool result. Anthropic trains probes to scan those results for potential injections. When a probe detects a likely attack, Claude is warned to treat the content with suspicion and, if needed, to check with the user before acting. The probes were first deployed with Claude Opus 4.5, and the types of attacks they cover have since been expanded.

*Action verification.* A classifier reviews what Claude is about to do, such as navigating to a new website or entering text into a page, and compares it with the original request. An action that does not match is blocked. This is the same mechanism as auto mode in Claude Code, and it lets Claude automatically approve actions it determines to be safe. Users who prefer manual approval can switch it off in their settings.